**Choosing columns for an adoption report**

The chief of staff at an engineering firm asks Daniel for a table showing each Claude chat project, how many people used it, and how much conversation happened there. Daniel needs to know which values he can fill in.

The Claude API's Get Chat Project Usage endpoint supplies them. It is available on a Claude Enterprise plan and requires an API key with the `read:analytics` scope. Every row in the response's `data` array identifies a project with `project_id` (a tagged identifier such as `claude_proj_...`) and `project_name`. Three fields report activity:

- `distinct_user_count`: distinct users who used the project on the requested day, or over the requested window in date-range mode.
- `distinct_conversation_count`: distinct conversations in the project.
- `message_count`: messages sent in the project on the requested day.

Daniel allows for blanks, because `distinct_conversation_count` is null on aggregated rows where a distinct count cannot be computed.